# The Claude widget for Android: an overview

The Claude widget for Android brings core Claude features onto the device's home screen. Its purpose is speed of access: a single tap on the widget is enough to start a new chat, capture an image, or use voice dictation.

Those three actions correspond to the widget's three quick-access buttons. One is a camera button, used to capture images and share them with Claude. Another is a microphone button, used for voice dictation. The third, which is the primary button, is the chat button for beginning a new conversation.

The chat button can be recognized by Claude's spark icon. Tapping it starts a new conversation with Claude instantly. A person who thinks of a question while looking at the home screen taps the spark icon and is in a fresh chat.

A usage limit is the cap on how much a person can use Claude, and the widget offers no way around it. Every interaction that begins from the Claude Android widget counts toward the user's usage limit. The rule covers all three buttons equally, so a conversation begun with the spark icon, a photo taken through the camera button, and a message dictated through the microphone button are all counted.